**Claude stopped approving, yet the author still gets through**

After tightening the rules around review files, a security engineer named Omar noticed two things. Claude no longer approved pull requests touching `REVIEW.md`, and an author had met the requirement with no second reader. Both follow from the verdict in his Claude Approvals rule for protected files (files that control how pull requests are reviewed):

```yaml
verdict: { claude: comments, seats: 1 }
```

With `claude: comments`, Claude withholds its approval from every pull request that changes one of the files in the rule's `paths`. The `seats: 1` part asks for one person, and the author alone can meet it unless the rule excludes authors.

To require somebody else, Omar edits that same rule in `.claude/approvals.yml`:

```yaml
verdict: { claude: comments, seats: [{ count: 1, from: [humans, "!pr/authors"] }] }
```

`"!pr/authors"` removes the accounts that GitHub names as having written or pushed a commit or opened the pull request.